Item B10 of Anthropic's binder-gauntlet skill, the last item of its developability profile, lists what must go to the lab for designed protein binders whatever the computational results say. The list has these entries: expression/solubility/SEC, affinity and kinetics, a specificity panel, Tm, protease/serum stability, the structure of the complex, in-vitro immunogenicity and any pharmacokinetics (PK).